**How `NUDGE_TURN` maps to the loop counter**

In Anthropic's Python example for the beta advisor tool, `NUDGE_TURN` identifies the assistant turn that the reminder precedes. Since the message has to be in `messages` before that turn is generated, the loop appends it at the end of turn `NUDGE_TURN - 1`, and only while `advisor_called` is false.

```python
NUDGE_TURN = 2  # inject before this assistant turn if no advisor call yet

if turn == NUDGE_TURN - 1 and not advisor_called:
    messages.append({"role": "user", "content": NUDGE_TEXT})
```

Here `turn` counts from 1 and `NUDGE_TEXT` is the reminder string. With the default of 2, the executor model has typically oriented on the task without yet committing to an approach.